A Complete Project Package takes 1-6 weeks and comes from orchestrating the complete workflow, which is the job of Skill 9, Meta-Framework. A Project Communication Package takes 3-5 days and comes from drawing the work together into a coherent plan, the job of Skill 8, Integration & Synthesis. Both close the nine-skill framework of the scientific-problem-selection skill, published in the Bio-Research plugin of Anthropic's knowledge-work-plugins GitHub repository.